Refining future accrual estimates depends on comparing actual amounts with what was accrued. Alongside that tracking, a preparer should record what each estimate rested on (a PO, or purchase order, amount, the contract terms or the historical run-rate) and apply the same estimation method from one period to the next. The accrual itself should reverse in the period that follows, preferably by auto-reversal. These practices for accounts payable accruals, meaning amounts for items received but uninvoiced at period end, are set out in Anthropic's finance plugin, in the `journal-entry-prep` skill.